# Choosing an Anthropic Go SDK 1.x version by Claude model

A Go project that calls a specific Claude model can use the release history of the Anthropic Go SDK (anthropic-sdk-go) to set its minimum SDK version. Find the model below and pick that release or a newer one.

| Model ID | First supported in | Date | Arrived alongside |
|---|---|---|---|
| `claude-opus-4-7` | 1.37.0 | 2026-04-16 | token budgets, `user_profiles` |
| `claude-opus-4-8` | 1.46.0 | 2026-05-28 | mid-conversation system blocks, `usage.output_tokens_details` |
| `claude-mythos-5`, `claude-fable-5` | 1.49.0 | 2026-06-09 | server-side fallbacks on refusal, a client-side fallbacks middleware |
| `claude-sonnet-5` | 1.54.0 | 2026-06-30 | no other feature listed |
| `claude-opus-5` | 1.61.0 | 2026-07-24 | tool addition and removal blocks, `tool_change` events |

**If you are moving off an older model.** Claude Sonnet 4 and Claude Opus 4 were marked deprecated in 1.36.0 (2026-04-14). Claude Opus 4.1 received the same mark in 1.47.0 (2026-06-05).

**If your Go toolchain is old.** Release 1.47.0 also raised the required Go version to 1.24. Support for `claude-opus-4-7` and `claude-opus-4-8` came before that change, while support for `claude-mythos-5`, `claude-fable-5`, `claude-sonnet-5` and `claude-opus-5` came after it. Targeting any of those four through the release that added it therefore means building with Go 1.24.

**If refusals need a fallback.** The client-side middleware from 1.49.0 was written for API providers that do not support server-side fallbacks. Where server-side fallbacks are supported, 1.49.0 covered them directly. Release 1.61.0 extended both paths: it added a server-side fallbacks default option and expanded the client-side fallback credit token types.